Step 2 of the `supplier-quote-request` skill in Anthropic's Claude for Manufacturing plugin assembles the technical package for a supplier quote request. Claude is told to pull the drawing and specification and verify the revision against the item master in the plant's ERP system. In the skill's words, "A revision mismatch is a hard stop, not a warning." Claude takes the revision from the drawing's title block rather than the filename. When the two revisions disagree, it reports both with their sources and does not resolve the conflict, because this is a controlled-document question with an owner.